**I've automated plenty of data pipelines. Why would pulling registry answers from medical records, the problem Carta Healthcare works on, be any harder?**

The difficulty lies in the documentation and in the judgment the answers need, not only in the volume. Anthropic's case study on Carta Healthcare describes clinical documentation as messy, inconsistent and often scattered across multiple systems and formats. Even within one hospital, the right answer to a registry question may require interpretation, reconciliation of conflicting notes and a deep understanding of clinical intent. The case study gives that complexity as the reason traditional attempts to automate clinical data abstraction (extracting registry answers from hospital records) often fall short, and also why purely manual workflows remain expensive and difficult to sustain.